The comps-analysis skill in anthropics/financial-services includes cross-sheet and formatting formulas in its Excel reference for comparable company analyses. It shows a direct reference to another sheet, a `VLOOKUP` against a data table, and `INDEX` combined with `MATCH` for advanced lookups. Two `TEXT` formulas format a value as a percentage or add a thousands separator.

```excel
='Sheet1'!B7             // Reference another sheet
=VLOOKUP(A7, Table1, 2)  // Lookup from data table
=INDEX(MATCH())          // Advanced lookup
=TEXT(B7, "0.0%")        // Format as percentage
=TEXT(C7, "#,##0")       // Thousands separator
```